**So once I join an Anthropic research study, the Supplemental Anthropic Interviewer Privacy Policy replaces the regular Privacy Policy, right?**

No, it adds to it. The Supplemental Anthropic Interviewer Privacy Policy, which applies to people who participate in Anthropic research studies, surveys, or interviews, is a supplement to the Anthropic Privacy Policy and is meant to be read alongside it. On any matter that the supplement addresses, it applies in addition to the Privacy Policy, so both documents govern that matter. The two also share vocabulary. If you meet a capitalized term in the supplement that it never defines, such as "Services", use the meaning that the main Privacy Policy gives it.